**Permit only some hosts, or forbid some hosts**

There are two ways to limit a web tool in Claude Managed Agents, which uses the `managed-agents-2026-04-01` beta header. To confine `web_search` or `web_fetch` to a fixed set of hosts, use `allowed_domains` (`allowedDomains` in Java and PHP, `AllowedDomains` in C# and Go). To keep the tool away from particular hosts, use `blocked_domains` (`blockedDomains` in Java and PHP, `BlockedDomains` in C# and Go). The chosen list goes on that tool's entry in the agent toolset's `configs`, and the two cannot be combined on one entry. A Python blocklist entry:

```python
{"name": "web_fetch", "blocked_domains": ["ads.example.com"]}
```